**Following a Claude Enterprise MCP tunnel rollout on Kubernetes**

After deploying a change to a Claude Enterprise MCP tunnel, the operator needs to see how the deployment progresses and then which pods exist. It makes no difference whether a Helm upgrade, an Argo CD sync or `kubectl apply` delivered the change. Progress comes from `rollout status`, and the pod list comes afterward from `get pods` filtered on the gateway label. Swap in your install name if it isn't `mcp-tunnel`.

```bash
kubectl -n mcp-tunnel rollout status deployment/mcp-tunnel
kubectl -n mcp-tunnel get pods -l app.kubernetes.io/component=gateway
```